**The depth setting changes location**

Because the old budget was nested inside the `thinking` dictionary, a natural guess is that its replacement goes there too. It doesn't. In the Python SDK for the Claude API, extended thinking was written as `thinking={"type": "enabled", "budget_tokens": 10000}`. With adaptive thinking, that dictionary shrinks to the type, and depth moves out to `effort` under `output_config`. Here `client` is an `anthropic.Anthropic()` instance and the model is Claude Sonnet 4.6:

```python
prompt = "A $120 jacket is 25% off. What do I pay?"

response = client.messages.create(
    model="claude-sonnet-4-6",
    max_tokens=16000,
    thinking={"type": "adaptive"},
    output_config={"effort": "high"},
    messages=[{"role": "user", "content": prompt}],
)
```